While reviewing a pull request, Anneli compares three versions of a helper that edits where her organization's Claude traces are sent: one for the direct Claude API, one for Google Cloud (Anthropic managed) and one for Claude Platform on AWS. The AWS version names a workspace in a header and the others don't. She suspects a copy-paste leftover and is about to ask for its removal.

The difference is expected. All three helpers call Update a Telemetry Destination, POST `/v1/organizations/telemetry_destinations/{destination_id}`, where a telemetry destination is an OTLP/HTTP endpoint receiving OpenTelemetry spans. The curl example for Claude Platform on AWS sends this header:

```bash
-H "anthropic-workspace-id: $ANTHROPIC_AWS_WORKSPACE_ID"
```

The direct Claude API example and the Google Cloud example for the same endpoint don't include it. Anneli leaves `anthropic-workspace-id` in the AWS helper and checks that `ANTHROPIC_AWS_WORKSPACE_ID` is set where it runs.